Scheduled, drafted and handoff are the three labels an owner may see on the per-channel status pill of each row in a finished campaign's calendar table. Every row also carries a panel with the approved copy, caption or email, plus the link to its exported PNG. This view is an HTML artifact delivered in addition to the written summary, not in place of it, at the final checkpoint of canva-creator in Anthropic's small-business plugin.